Templates is a two-endpoint table under Zoom Meeting in the granular OAuth scopes reference of the Zoom plugin (anthropics/knowledge-work-plugins). According to it, "List meeting templates" uses `meeting:read:list_templates`, and "Create a meeting template from an existing meeting" uses `meeting:write:template`. Each scope is also offered with an `:admin` or a `:master` suffix, for example `meeting:read:list_templates:admin` and `meeting:write:template:master`.